**Q: Besides reviews, what goes into customer sentiment in the growth-pulse skill, and where are the lines drawn?**

The customer sentiment view of the growth-pulse skill, in Anthropic's small-business plugin, includes two metrics beyond review scores. Disputes and chargebacks, meaning payments that customers contest or reverse, are measured as a share of transactions: green is under 0.5%, yellow is 0.5% to 1%, and red is above 1%. Repeat purchase rate has only two levels in the skill's thresholds file. It is green when flat or improving and red when down more than 10% versus the prior period, with no yellow band listed. The file calls its cutoffs small-business defaults that should be tuned to the owner's actual targets.